Each control in a Compliance API Security posture response carries a `section` value, for example `identity_access` on the `sso_enabled` control, and no other field groups the entries. Counting by `section` is possible, but the rows will differ from those on the Security posture page. That page arranges controls by product and does not build its groups from sections alone, so its product groups cannot be rebuilt from the response.